**Two signatures in one MCP `webhook-signature` header**

A webhook receiver may see a header value with several signatures separated by spaces:

```
v1,<sigA> v1,<sigB>
```

One valid signature among them is enough to accept the delivery. Under SEP-3415, the MCP Events extension created 2026-10-05, this happens when a server dual-signs with an old and a new secret for a brief grace period, a SHOULD-level behavior that lets in-flight deliveries verify under either secret. The trigger is always the client, which refreshed its subscription with a different `delivery.secret`, as servers never start the change themselves. The process is called secret rotation.